Heavy usage by one person on a sales-assisted Claude Enterprise plan shows up as a larger bill, not as a lockout for teammates. Usage isn't prepaid, so there is no pool of credits to run dry. Each member's consumption is metered and added to the same monthly invoice, where the organization sees its usage for that billing period. Capping how high the total can go takes a separate step: configuring spend limits.